Human institutional knowledge never lasts across a project's whole lifetime the way written AI context does, according to Anthropic's account of how Brendan MacLean uses Claude Code on Skyline, the open source protein analysis software at the University of Washington's MacCoss Lab. That account says the knowledge recorded for Claude, after it has been built, stays available to every contributor and persists as long as the project does. For Skyline, this context is held in the pwiz-ai repository.